**While debugging `spawn.sh` I noticed `ANTHROPIC_ENVIRONMENT_KEY` is set inside it. Is that expected, and what else does the poller provide?**

It's expected. For Claude Managed Agents (beta), the poller started with `ant beta:worker poll --on-work` sets four environment variables for the spawn script it calls:

- `ANTHROPIC_WORK_ID`
- `ANTHROPIC_SESSION_ID`
- `ANTHROPIC_ENVIRONMENT_ID`
- `ANTHROPIC_ENVIRONMENT_KEY`

`ANTHROPIC_BASE_URL` is different: it reaches the script only if you set it on the poller's host. `ANTHROPIC_WORK_SECRET` isn't one of the four either, and the script reads it from the work item JSON on standard input.

The environment key gives access to every session in the environment, so leave it on the host and don't forward it into the sandbox that the script launches.